A site missing from `claude_in_chrome_blocked_sites` ("Blocked sites") is not necessarily open to Claude's browsers. If the organization blocks sites by default (`block`), the only usable sites are the ones listed in `claude_in_chrome_allowed_sites` ("Allowed sites"). If it allows them by default (`allow`), everything outside the blocked list is usable. The Compliance API's effective organization settings response tells which rule is in force through the string setting `claude_in_chrome_default_site_policy`, whose admin label is "Default for all sites".